Three translators at an agency score test answers from the same prompt, and their marks disagree because each has a different picture of what a perfect answer looks like. Their team lead, Yusuf, wants a shared reference point.

The prompt evaluator in the Anthropic Console lets users test prompts under various scenarios. On October 14, 2024, Anthropic announced an optional "ideal output" column in the Evaluations tab, added to help benchmark and improve prompt performance. Anthropic says the column helps users grade model outputs effectively and consistently on a 5-point scale. Yusuf's team can fill the column with the answer they consider best for each test case and grade against it. After testing, they can give Claude feedback in the Console's prompt improver on what still isn't working.